The analytics team at a retailer keeps a shared document of approved queries and pastes them into Claude by hand. Hamid, their lead, hears that the organization recently enabled a way to mark queries as trusted, and he wants confirmation before retiring the document.

The feature is Claude Data certified queries: an organization setting lets members mark queries as trusted for Claude to reuse. To confirm the change, an administrator reads the Compliance API feed at `GET /v1/compliance/activities` and checks the `updates` array of `ClaudeOrganizationSettingsUpdated` activities for `claude_data_certified_queries_enabled`:

```json
{
  "type": "claude_data_certified_queries_enabled",
  "previous_value": false,
  "current_value": true
}
```

Its `previous_value` and `current_value` are optional booleans that can be null. The choice of which plugin holds the certified queries is reported under a different type, `claude_data_certified_queries_plugin_id`.